Getting a working local copy for development starts on GitHub, with a fork, which is then cloned to the contributor's machine. Inside the cloned directory, one Bun command pulls in the dependencies:

```bash
bun install
```

The last step makes an Anthropic API key available to the shell:

```bash
export ANTHROPIC_API_KEY="your-api-key-here"
```

This fork, clone, install and export sequence is the setup that the contributing guide of anthropics/claude-code-action gives for Claude Code Action, the Claude Code action for GitHub pull requests and issues.